**Does the direct-message triage that Cyera's VP of AI uses run on a schedule and answer Slack for him?**

Neither. Steve Klementowski said he runs his DM triage manually, and he sends the replies himself. The triage looks through all of his direct messages and checks whether he has responded and whether he needs to. Where a reply is needed, it researches his calendar, Google Drive, Notion, past call recordings and Snowflake, then drafts a response. He goes into Slack and hits send. Klementowski estimated that each run probably saves him 30 minutes.